**12 at a time: the concurrency cap in Claude Code hooks**

If 15 prompt or agent hooks match one event, 12 start immediately and the remaining three begin as running ones complete. Waiting costs those three none of their allotted time, since the `timeout` clock for each starts only when the hook itself does. Apart from this limit of 12 on `prompt` and `agent` handlers, Claude Code runs an event's matching hooks in parallel.